Aisha's nonprofit runs a virtual gala on Zoom Events with general, student and patron admission. She wants to add a new category, edit another and retire a third, all from her organization's admin panel. In the Zoom Events API these categories are ticket types. The partner-built Zoom plugin for Claude counts eight operations under the Ticket Types tag, and four of them manage the types themselves:

```
GET    /zoom_events/events/{eventId}/ticket_types                 getEventTicketTypes
POST   /zoom_events/events/{eventId}/ticket_types                 createTicketType
PATCH  /zoom_events/events/{eventId}/ticket_types/{ticketTypeId}  updateTicketType
DELETE /zoom_events/events/{eventId}/ticket_types/{ticketTypeId}  deleteEventTicketType
```

The panel lists and creates ticket types with only the event ID. Editing or deleting one also requires its `ticketTypeId`. The tag's other four operations deal with registration questions.